An engineering manager's weekly digest reports that "Claude Code sharing changed", and nobody can tell what that means. The digest script matches any setting name containing `ccr`, which merges two different settings. In the Compliance API feed at `GET /v1/compliance/activities`, the `updates` array of a `ClaudeOrganizationSettingsUpdated` activity separates them by `type`. An entry of type `claude_ai_ccr_sharing_enabled` means that the Claude.ai setting for sharing remote Claude Code sessions was changed. An entry of type `claude_ai_ccr_support_sharing_enabled` means that the setting for Anthropic support access to Claude Code sessions was changed. The fix is to compare the whole `type` string and give each one its own label. Both entries have boolean `previous_value` and `current_value` fields, optional and nullable, so one formatting routine can print the before and after states for either.